**My Go service patches Claude Tag Bundle credentials without ever loading the secret. Most edits pass, but some come back as `credential_auth_required`. What separates them?**

The error message states the rule:

```text
auth: must include the secret in an update that lets the credential match more requests or changes another field of auth
```

So the Claude Tag API (beta, Claude Enterprise only) wants the secret in two kinds of update: one that broadens the requests the credential matches, and one that alters another field inside `auth`. The status is `400`. Your service needs access to the secret for those edits. Send the same update again with the secret in `auth`, which the Go SDK, like the C# SDK, names `Auth`.